**Escaping a leading `@` in `ant` input**

The backslash escape for `@` lets the `ant` CLI for the Claude API send a leading `@` as text, since `@` normally begins a file reference. It applies in stdin documents and in structured flag values such as the value of `--message`. The form depends on the quotes in the YAML or JSON itself, and the shell's quotes play no part:

* YAML or JSON with double quotes: `"\\@username"`
* YAML with single quotes or no quotes: `\@username`